**No message, no charge: failed requests inside a batch**

Now and then a request in a Claude Message Batch produces no message at all, perhaps because it was invalid or because an internal server error occurred. Such a request costs nothing. To learn what went wrong, read the error that the Message Batches API attaches to the request's result, which uses the standard error shape and sits in `result.error`. The result type for this situation is `errored`.